Designers using a website builder click "generate page" and wait for Claude to finish a long block of HTML. The developer has been cutting prompts short in the hope of shaving seconds.

Fast mode in the Claude API is a candidate, with conditions to verify first. It has its own list of supported models, and whether a beta header is needed depends on the model. Platform availability, access, pricing and rate limits are also specific to fast mode, including which tokens the pricing applies to. It can't be combined with certain things, and it interacts with prompt caching, which matters if the builder caches its templates. A documented fallback pattern exists as well.

The page at `https://platform.claude.com/docs/en/build-with-claude/fast-mode.md` gives these details and explains what is sped up, comparing output tokens per second with time to first token. That comparison shows whether fast mode targets this app's delay.